The request body of `POST /v1/organizations/webhooks`, the beta Claude API operation for creating an organization webhook endpoint, has four parameters. `enabled_events` is required and lists the event types to deliver, with at least one entry. `url` is also required and gives the HTTPS URL that deliveries are sent to, with a minimum length of 1. `name`, a short label, and `description`, notes about the endpoint, are optional. The request needs the `anthropic-beta: webhooks-2026-10-07` header.

```json
{
  "enabled_events": ["external_key.failed"],
  "url": "https://example.com/anthropic-webhooks"
}
```